**Who can break the link between my app and someone's Claude account: me, them, or both?**

Both. That link is called a sign-in connection, part of signing in with Claude (a Beta Service), and there are three ways to end it:

1. Your app calls the revocation endpoint, `https://auth.claude.com/v1/oauth/revoke`.
2. You unlink it in the Claude Console.
3. The user unlinks your app on claude.ai, in **Settings > Account** under **External apps you signed in to with Claude**.

None of the three can be undone. Getting linked again takes action from the user, who must sign in and approve offline access once more. The result is a new connection, not the old one restored.